After a quick hand edit, Sofia's Claude Code plugin still loads, but the automatic steps it used to run have stopped. She is a QA engineer, and she had been adjusting the plugin's hooks in `hooks/hooks.json`.

A syntax slip in that file explains the symptom. While `hooks/hooks.json` isn't valid JSON, a Claude Code session loads the plugin without the hooks in that file. The validator exposes the mistake:

```shell
claude plugin validate <path>
```

It prints `Invalid JSON syntax: <parse error>` when either the manifest or `hooks/hooks.json` isn't valid JSON. Sofia should read the parse error, correct the JSON in the affected file, and run `claude plugin validate` again until no errors are printed. The hooks in that file stay missing from her sessions until the JSON is fixed.